Rate limits and Spend limits are the two Claude Console pages that cover an organization's Claude API limits. The first, at `platform.claude.com/spending/rate-limits`, lists the organization's usage tier and its current limits. The second, at `platform.claude.com/spending/spend-limits`, shows the monthly spend cap (the most the organization can spend in a calendar month) and is where the organization sets a spend limit of its own.